As a Claude Code plugin, the `claude-api` skill (an Agent Skill with reference material for the Claude API) can be installed in two ways. The first is to send Claude Code this request:

```text
Install the claude-api plugin from the anthropics/skills plugin marketplace
```

The second is manual. Add the marketplace, then install the plugin:

```text
/plugin marketplace add anthropics/skills
/plugin install claude-api@anthropic-agent-skills
```